**Q: My React Native app using Zoom's Meeting SDK just handed me a bare number as an error. Where am I supposed to find out what it means?**

Look it up in the documentation for the platform that produced it. The Zoom plugin's React Native Meeting SDK architecture notes (anthropics/knowledge-work-plugins repository) state that numeric error codes from native must be interpreted by platform docs. The package `@zoom/meetingsdk-react-native` wraps Zoom's native Meeting SDKs, which are MobileRTC on iOS and ZoomSDK on Android, with the `RNZoomSDK` native module as the layer above them. First note which platform the app was running on. For a code seen on iOS, use the iOS documentation, and for one seen on Android, use the Android documentation.